Several staff at a logistics firm tell the help desk that signing in to Claude through single sign-on (SSO) now takes an extra step. Tomás, the IT lead, suspects a setting changed and wants to confirm it instead of guessing.

He can query the Claude Compliance API activity feed, which lists activities for his tenant. The `org_magic_link_second_factor_toggled` activity records that the organization's magic link second factor was toggled:

```
GET /v1/compliance/activities?activity_types[]=org_magic_link_second_factor_toggled
```

The boolean `enabled` field describes the state after the change. A value of `true` means members signing in with SSO must also complete a magic link as a second factor, and `false` means they do not have to. The same activity type covers both directions, so Tomás has to read `enabled` and not just count records. The `actor` field shows who made the change.